**Q: Why bother adding defaults to MCP elicitation forms? What was broken?**

Users were typing things the server could have filled in. Elicitation in the Model Context Protocol lets a tool request information on demand, but before SEP-1034 (the proposal created on 2025-07-22) only `BooleanSchema` accepted a default value in those requests. A server had no way to supply a sensible starting value for a text input, a number or an enum selection. People had to enter obvious information by hand, such as the recipients of an email reply, which added overhead and made the interaction less natural. SEP-1034 addressed this by adding an optional `default` to `StringSchema`, `NumberSchema` and `EnumSchema`.